Marcus leads the on-call rotation for an online ticket seller. He wants an error report waiting each weekday, a way to try it immediately, and a place to look when a morning's report is missing. The Sentry triage quickstart for Claude Managed Agents (`managed-agents/sentry` in anthropics/claude-quickstarts) has a script for each need.

`deploy.py` calls `deployments.create` with a cron schedule, or `update` to re-pin a deployment that already exists. `run_now.py` triggers a manual run, streams the session and downloads the report. `runs.py` shows run history and failures.

```bash
uv run python deploy.py
uv run python run_now.py
```

The first command schedules the agent for weekday mornings at 9 AM Eastern. The second lets Marcus see a result without waiting, and saves `TRIAGE_REPORT.md` to `reports/<session_id>/`. When a scheduled morning goes wrong, `runs.py` is the file that lists the failure.